**Q: How many skills ship with the Bright Data plugin for Claude Code, and what do they cover? I've seen two different numbers.**

Both numbers appear on the plugin's Claude marketplace listing. The description says the Bright Data plugin provides 9 skills, while the short tagline at the top says "7 skills", so the listing is inconsistent on the count. The description lists the areas the skills span: web scraping, search, structured data feeds, a guided scraper builder, and access to 60+ MCP (Model Context Protocol) tools for advanced browser automation and data collection. The listing also mentions background skills, which provide best-practice references for Bright Data's Web Unlocker, SERP API, Web Scraper API, Browser API and Python SDK.